**How a tool approval prompt reaches a remote channel user**

As soon as a permission dialog opens, Claude Code itself, rather than Claude, notifies any channel (MCP event server) that opted in to permission relay. The `webhook.ts` TypeScript sample sends the details outward and ends with `Reply "yes <request_id>" or "no <request_id>"`. Two of the four fields, `description` and `input_preview`, should be handled as untrusted text. Team and Enterprise organizations must enable this research preview feature. The method is `notifications/claude/channel/permission_request`:

```ts
const PermissionRequestSchema = z.object({
  method: z.literal('notifications/claude/channel/permission_request'),
  params: z.object({
    request_id: z.string(),
    tool_name: z.string(),
    description: z.string(),
    input_preview: z.string(),
  }),
})
```